Once an Owner has helped add your new certificate authority (CA) to a Claude Enterprise MCP tunnel, the setup component in the Helm deployment still needs the CA's files. Under the "Your own CA" option, change to the directory where `ca.crt` and `ca.key` sit and load both into a Secret, substituting your install name if it isn't `mcp-tunnel`:

```bash
kubectl -n mcp-tunnel create secret generic tunnel-ca \
  --from-file=ca.crt --from-file=ca.key
```

The chart learns the Secret's name from `values.yaml`, where the old `certificates` block gives way to one that uses the `caSecret` key:

```yaml
certificates:
  caSecret: tunnel-ca
```